**Interrupted tasks that resume within 24 hours**

Quitting the app, an update or a crash can cut off a task or a scheduled run on the user's computer. Beginning with Claude Desktop v19.39161.1 (2026-12-17), that work picked up again the next time Claude started or the user opened it, provided the interruption happened in the previous 24 hours. Because quitting no longer reliably finished a task, a user who wants one ended for good presses Stop.